Diego supports a university library whose catalog tools come from an MCP server. He wants one setting for all of those tools and a different setting for a single one, and he is looking for where each belongs in Terraform.

The Anthropic Terraform provider's `anthropic_beta_bedrock_agent` resource, a Managed Agents agent on Amazon Bedrock, has a `tools.mcp_toolset` entry with three optional attributes. `mcp_server_name` names the MCP server, `default_config` is the default configuration for all tools from that server, and `configs` is a list of per-tool configuration overrides.

Diego disables the server's tools by default and overrides that for one tool. The server name must match one in the `mcp_servers` array.

```terraform
tools = [{
  mcp_toolset = {
    mcp_server_name = "catalog"
    default_config  = { enabled = false }
    configs         = [{ name = "search_titles", enabled = true }]
  }
}]
```